After a release fails, Amara, a release manager, usually messages an engineer with two sentences to paste into Claude Code and a reminder of which project to open. She wants to send one clickable item.

A Claude Code deep link carries both the repository and the prompt:

```text
claude-cli://open?repo=acme/payments&q=Investigate%20the%20failed%20deploy%20of%20payments-api.%0ACheck%20recent%20commits%20to%20main%20and%20the%20last%20successful%20build.
```

A click opens a new terminal window, starts Claude Code in the engineer's local clone of `acme/payments`, and fills the prompt box with the decoded text, where `%0A` has become a line break:

```text
Investigate the failed deploy of payments-api.
Check recent commits to main and the last successful build.
```

The engineer can edit it before pressing Enter. For another project, Amara replaces `acme/payments` with that repository's `owner/name` slug. Without a matching clone, the session opens in the home directory.